Ingrid writes procedures for a logistics team's AI agent and edits them while testing. Her changes never take effect until she restarts the session, so she asks the agent's developer whether that is unavoidable.

It is a design choice in an Agent Skills client. A skill's body is the markdown content after the frontmatter in its `SKILL.md` file, and the client can obtain it at either of two moments. Storing the body at discovery time makes activation (loading the full instructions) faster. Reading it at activation time from `location`, the absolute path to the `SKILL.md` file, uses less memory in aggregate and picks up changes to skill files between activations.

The developer had been storing bodies at discovery. He switches to reading from `location`, and Ingrid's edits to the body now appear the next time the skill is activated.